A project that calls the Claude API from Python 3.9 falls below the interpreter floor of the SDK's 1.x line. Before upgrading the `anthropic` package from 0.x, a developer should compare the project's Python version with that floor. For `anthropic` 1.x, the oldest supported version is Python 3.10.